**If the model follows an instruction, does deleting it cut cost?**

*I get that ignored prompt text is harmless. But when my Claude agent really obeys busywork like writing a plan file, removing it has to lower the bill, doesn't it?*

Not necessarily. One measured cost-reduction case checked which instructions in a prompt's opening text the runs engaged with. A forced-reasoning ritual was fully ignored, while a plan-file instruction was obeyed in 17 of 20 runs. Deleting all of it, obeyed and ignored alike, saved nothing. Per-run cost in that case was bound by turn count and context growth, not by the opener text. The finding goes further than "dead text gets ignored": even the scaffolding that was followed was not where the cost lived. Measure the deletion on your own eval.